`items` is the read-only list that the `anthropic_beta_vaults` data source returns in the Anthropic Terraform provider. Each entry describes one vault and carries six attributes: `id`, `display_name`, `metadata`, `created_at`, `updated_at` and `archived_at`. All six are read-only, so a configuration refers to them in expressions and does not set them in the data block.

```hcl
data "anthropic_beta_vaults" "all" {}

output "vault_ids" {
  value = data.anthropic_beta_vaults.all.items[*].id
}
```